Transcripts that persist until you delete them are part of how sessions work in Claude Managed Agents, since a session is a stateful resource. On Zero Data Retention (ZDR), only self-hosted Managed Agents under Legacy ZDR is eligible; this beta feature otherwise is not. Coverage under a HIPAA Business Associate Agreement (BAA) is also not currently available for Managed Agents.